Eight models lose task budget support in one particular move between hostings. Task budgets are the Messages API beta for advisory token totals across an agentic loop. The eight are Claude Opus 4.7, Claude Opus 5.6, the Mythos models 5, 5.1 and 5.2, and the Fable models 5, 5.1 and 5.2. The gap does not occur between the Google managed and Anthropic managed offerings of Claude Models on Google Cloud, whose lists match. It occurs when going from Microsoft Foundry (hosted on Anthropic) to Microsoft Foundry (hosted on Azure).